**Is a fresh install open to the internet?**

A surf-forecast developer rents a cloud machine with a public IP address and starts the server for self-hosted Claude Managed Agents on it, the setup in which you run the server, its database, and the sandboxes yourself. She changed no settings and now wonders whether strangers can send it requests.

They can't reach its API. The server accepts API requests on one address and port, and the default is `127.0.0.1:8400`. That is a loopback address, so only programs on the same machine can connect to it.

When her forecasting app later moves to a second machine, she sets `server.addr`, which changes both the address and the port. From then on, who can connect depends on the address she chose, and the credentials that the server accepts govern the API requests.